**IP allowlist setup: collect first, save last**

The Claude IP allowlist (beta) takes effect for the entire organization, and any address missing from it loses access to the covered endpoints, including Claude Managed Agents ones, and to the Claude Console. Setup has two steps. Gather the public IPv4 and IPv6 addresses or ranges that traffic leaves from, for every network the organization uses, bearing in mind that home and mobile addresses can change without notice. Then an organization admin adds all of them before saving.